State, policies around mutation, lifecycle transitions and integrations with external systems make up a lot of software, in the view of Sesh Nalla, VP of engineering at Datadog. He describes this shape as control logic around database APIs. Any software that has it, he said, is a candidate for Datadog's specification-driven kernel, Temper, and this is the sense in which he said Temper could be universal. Nalla called it a surprise that the system began to feel more general than infrastructure for agents.